**Q: I'm adding a device picker to an app built on the Zoom Video SDK for Web. I believe the microphone and the speaker are changed with two separate calls. Is that so?**

Yes, each audio device has its own method on the media stream. The microphone is changed with `switchMicrophone(micId)` and the speaker with `switchSpeaker(speakerId)`, where the argument is the ID of the device to use. Both calls are async, so use `await`.

```javascript
// Switch microphone/speaker
await stream.switchMicrophone(micId);
await stream.switchSpeaker(speakerId);
```

If the picker also covers video, the matching call for the camera is `await stream.switchCamera(deviceId)`. The `stream` object comes from `client.getMediaStream()`, which you call only after `client.join()` completes.